**Plugins and WSL sessions**

Plugins are not available in Claude Code Desktop WSL sessions, the Code tab sessions that run inside a WSL 2 distribution on Windows. This sets them apart from features such as parallel sessions, side chats, visual diff review, branch and pull request status, and worktrees, all of which do work when a session runs inside the distribution.